The diagnose-tracking component of the Realize Plugin, available in the Claude plugin marketplace, examines the Taboola Pixel on an advertiser's site. It checks three things: whether the pixel is installed correctly, whether it is actually firing, and whether it is feeding conversions into Realize. After the diagnosis, diagnose-tracking routes the fix for the problem that it identifies.